CORS (cross-origin resource sharing) support is required of any custom OpenTelemetry collector endpoint that receives Claude for M365 telemetry. The reason is where the data comes from: each user's browser sends it straight to the endpoint, which makes all exports cross-origin. The origin of those posts is the add-in's taskpane, `https://pivot.claude.ai`.